Some Medicare policies are set at the national level and hold in the same way in every state. These are called National Coverage Determinations, abbreviated NCDs. To search them, the CMS Coverage MCP connector provides `cms_search_ncds`, a tool listed in the Healthcare MCP Tool Reference that accompanies Anthropic's Prior Authorization Review Skill for Claude Code.